A mobile developer at a fitness company wants her coding assistant to use a Mythos-class model. She searches Claude Code's own settings for a storage option, since her company's Anthropic workspaces are set to keep nothing.

The setting belongs to the workspace. When Claude Code runs through the Anthropic API, its data handling is governed by the workspace it operates in. Covered models (Mythos-class models and similar future models that Anthropic designates) require 30-day retention of prompts and outputs, effective June 9, 2026. If the workspace has retention enabled in place of zero data retention, Claude Code can use those models. For developers who sign in directly, as she does, retention has to be enabled on the organization's Claude Code workspace. Workspace retention is turned on in the developer console under Workspace > Manage > Privacy Controls.